**The portal opens but shows no ZDR terms**

An admin who opens the Verification Portal and finds no Platform Zero Data Retention terms should contact the Anthropic account team before going further. One possible cause is specific to Claude Models on Google Cloud (Google managed), where linking a project may have to come first. The choice of project is a question for the account team, and the link in question is the one made for **Customer use**.